Luis is leaving his agency's data team on Friday. He set up the script that pulls Claude for Government usage reports and has had the credential it runs on. His manager assumes that access will end along with his account, or lapse after a while.

Neither assumption holds for admin API keys, the read-only credentials that let scripts fetch audit events or usage reports without signing in. They have no expiry date, and they aren't linked to whoever created them. A departure or a role change leaves the key working.

To stop it, an Owner, Primary Owner, or tenant administrator revokes it at **Settings > Admin API keys** in the organization admin portal. If the script must keep running, they first create a new key with the same **This key can read** choices, move the script to it, confirm that data arrives, and then revoke the one Luis held.